Writing a multi-agent program and setting it in motion happen during the same agent turn in Claude Managed Agents (beta), with no point where you are asked to confirm. If you want to look over the plan first, instruct the agent to lay out what the run will do and to hold until you approve. An unapproved run may still start, and the remedy is asking the agent to stop it. The execution in question is called a workflow run, and the program is a workflow.